Once Claude discovers a deferred tool through tool search, what it sees is more than the name, description and schema. The Claude API turns the `tool_reference` for that tool into the full definition, and any tool use examples attached to the tool are expanded along with it. There's no need to strip examples from a tool before deferring it. The field that gets this treatment is `input_examples`.